A catalog importer asks Claude to turn a giant supplier list into output with a fixed format. Prose jobs in the same app pause and continue smoothly, yet this one sometimes stops with nothing to continue from. Resumable Messages, in beta on the Claude API, can pause a long response and hand back a resumption token, but they don't do so at every stop. Some requests pause at fewer points, including those with a strict tool or an output format, so they can stop with no token.

The importer should check that `stop_details.resumption` exists and has the type `available` before it tries to resume. With no such token, it stops resuming and checks `stop_reason`. It should also keep any incomplete text. Resumable Messages troubleshooting covers how to continue a turn that has no token.